**We've finalized our production agents on Claude Platform on AWS and want them left exactly as they are. I wrote denies for create, update and delete. Good enough?**

Swap the third one. Agents support archiving only, with no hard delete, so there is no delete action to deny, and a `Delete*` wildcard has no effect on archiving. The write routes under `/v1/agents` and their IAM actions are:

| Action | Route |
| --- | --- |
| `CreateAgent` | `POST /v1/agents` |
| `UpdateAgent` | `POST /v1/agents/{id}` |
| `ArchiveAgent` | `POST /v1/agents/{id}/archive` |

Deny all three, each with the `aws-external-anthropic:` prefix, and no write route under `/v1/agents` remains available to that principal.